Filtering, reordering or editing Claude Sonnet 5.5's earlier output before a follow-up request breaks a rule of extended thinking with tools on the Claude API: previous assistant content has to be returned unchanged. The reason is that each thinking block carries a signature tied to the preceding conversation. Keeping thinking, text and `tool_use` blocks intact and in sequence is simplest when the Python code stores the response's block list, `response.content`, directly as an assistant message:

```python
assistant_blocks = response.content
full_conversation.append({"role": "assistant", "content": assistant_blocks})
```